**Q: Where does Anthropic explain how Claude is supposed to hook up MCP servers while tailoring a Cowork plugin to a company?**

That guidance is in the `mcp-servers.md` reference file of the cowork-plugin-customizer skill. The skill belongs to the cowork-plugin-management plugin in Anthropic's GitHub repository anthropics/knowledge-work-plugins, at `cowork-plugin-management/skills/cowork-plugin-customizer/references/mcp-servers.md`. The file, titled "MCP Discovery and Connection", explains how to find and connect MCP servers during plugin customization. It describes two tools for the job. `search_mcp_registry` searches the MCP directory for available connectors, and `suggest_connectors` displays Connect buttons so that users can install or connect the MCPs.